**Q: What happens to filters I type into a query, like `from:` or `in:`, when Anthropic's enterprise-search plugin searches several different tools?**

A: The plugin's search skill tells Claude to respect your filter syntax and apply it appropriately for each source, meaning each connected tool. The skill lists five filters: `from:` for sender or author, `in:` for channel, folder or location, `after:` and `before:` for dates, and `type:` for content type. Claude is instructed to translate them per tool. In chat, `from:` maps to the sender, `in:` to a channel or room, and dates to time range filters. In email, `from:` maps to the sender, and `type:` maps to attachment filters or subject-line searches as appropriate.